**Newbie question: the status API I want Claude to check from Slack has no auth at all. Should I create a Claude Tag Bundle credential with a dummy value?**

Skip the dummy credential. When a service needs no credential, allow its host instead. Bundle credentials, which Claude uses to call outside services from Slack, are for services that take an API key, a password or a private key, and your status API takes none of those.

GitHub is the other common case with its own route. Rather than storing a GitHub token as a Bundle credential, add the repositories to the Bundle. If you do later manage real credentials programmatically, note that the Claude Tag API is in beta and available only to Claude Enterprise organizations.